**`page_location` for a passage on page 5**

`page_location` is the citation type that the Claude API returns for PDF documents. Its `start_page_number` is 1-indexed and its `end_page_number` is exclusive, meaning that the end value names the first page outside the range. A sentence found on page 5 is therefore reported as 5 to 6.

```json
{
  "type": "page_location",
  "cited_text": "Water is essential for life.",
  "document_index": 1,
  "document_title": "PDF Document",
  "start_page_number": 5,
  "end_page_number": 6
}
```

Page 6 is not part of this citation.